Grace, a sales operations analyst, often needs launch dates that the product team posts in its own public Slack channel. She forwards those posts into the sales channel by hand. A teammate suggests letting Claude look them up, and another asks whether Claude would then be reading everyone's direct messages too.

Claude Tag, which adds Claude to a channel in a team workspace like Slack, draws a clear line here. An organization can give it access to information and data from other public channels, while DMs (direct messages) and private channels stay private. Grace's company, which needs a Team or Enterprise account to use Claude Tag, can give Claude access to the public product channel. Grace can then tag Claude in the sales channel and ask for the launch dates without forwarding posts herself.